**Q: Total beginner here. How do I log in with my GitHub account so I can publish to the MCP Registry? Is there a password prompt somewhere?**

You authorize in the browser instead. GitHub authentication for the official MCP Registry (in preview) is an OAuth flow that the `mcp-publisher` CLI tool starts. Go to your server project directory and run:

```bash
mcp-publisher login github
```

The tool prints a link and a code, then waits:

```text
To authenticate, please:
1. Go to: https://github.com/login/device
2. Enter code: ABCD-1234
3. Authorize this application
Waiting for authorization...
```

Open the link, follow the prompts and enter the code from your own terminal, since `ABCD-1234` is only a sample. Back in the terminal you should see "Successfully logged in". This interactive login currently grants only your personal namespace, `io.github.<your-username>/*`, and cannot publish to an organization namespace.